**Q: I'm new to Anthropic's skills repo on GitHub and someone mentioned "Forest Canopy." What is that, and where do I find it?**

Forest Canopy is a theme in the theme-factory skill, which is part of the anthropics/skills repository. Skills are folders of instructions, scripts and resources that Claude loads dynamically to improve performance on specialized tasks. The theme's definition is the Markdown file `skills/theme-factory/themes/forest-canopy.md`. That file describes Forest Canopy as "a natural and grounded theme featuring earth tones inspired by dense forest environments." After the description, it lists a color palette of four named colors, a header font and a body font, and the kinds of content that the theme is best used for.